# Questions and answers: refusals, thinking and sandboxes in the Anthropic C# SDK

**When did the C# SDK gain fallbacks for refusals?**
Version 12.28.0 (2026-06-09) added `claude-mythos-5` and `claude-fable-5` and, with them, support for server-side fallbacks on refusal.

**What if my API provider has no server-side fallbacks?**
The same release included client-side fallbacks middleware, intended for API providers that do not support the server-side kind. The choice between the two depends on what your provider supports.

**Where does a message response give structured detail about stopping?**
In `stop_details`, which 12.11.0 (2026-04-01) added to message responses. Gzip decompression was enabled in that release too.

**How does that differ from `ErrorType`?**
`ErrorType` is a property on API error exceptions, introduced in 12.10.0 (2026-03-31). It belongs to a thrown exception, whereas `stop_details` is part of a message response.

**Is the thinking display setting a beta?**
No. It became generally available in 12.10.0.

**Can I see thinking token counts while streaming?**
The `thinking-token-count` beta, supported from 12.23.0 (2026-05-21), supplies estimated tokens in thinking block deltas during streaming. The values are estimates.

**Does the SDK help with hosting a sandbox myself for Claude Managed Agents?**
Yes. Self-hosted sandboxes and accompanying sandbox helpers were added in 12.22.0 (2026-05-19).

**Two releases are dated 2026-06-09. Which one do I need?**
Version 12.28.0 has the two new models and fallbacks. Version 12.29.0 added Managed Agents deployments and environment variable credentials, so a project that uses deployments needs 12.29.0 or later.